`schema_enforcement_failed` tells an application that a Claude Opus 5.6 response did not match the schema it was supposed to follow. It applies to both structured outputs and strict tool use, and such mismatches are rare. The response should be thrown away, and the request retried a limited number of times. Amazon Bedrock is an exception: there the mismatch is returned as an error instead of this stop reason.